A launch email for a bicycle shop's spring sale goes out tomorrow, and Tomasz, who wrote it, wants a second pair of eyes. His worries are whether it sounds like the shop and whether any sentence promises more than the shop can back up.

Both worries fall within the stated purpose of the `brand-review` skill in Anthropic's Marketing plugin, from the knowledge-work-plugins repository on GitHub. Its description names three uses: checking a draft before it ships, auditing copy for voice consistency and terminology, and screening for unsubstantiated claims, missing disclaimers and other legal flags. Tomasz's email is a case of the first and third uses together. If the shop later wanted its existing copy examined for drifting voice or mixed-up terms, that would be the second use.